Having switched its lyric-sync agent to run commands on its own servers, a music-streaming startup copied over the old list of permitted hosts. During a test, a command reached a site that was not on the list, and the developer suspected a typo.

The list is simply not in force. In Claude Managed Agents, a cloud environment restricts outbound traffic through its `networking` block, for example `limited` with `allowed_hosts`. For an environment with `config: {type: "self_hosted"}`, tools execute in a container the startup controls, and the `networking` block does not apply. Egress is the startup's to control, so the restriction has to be enforced in its own infrastructure.

Two more differences need checking in the same migration. Mounting of `file` and `github_repository` resources behaves differently in a self-hosted environment than in a cloud one, and so do memory stores.